How can an organization choose, ahead of time, the settings for workspaces that its teams haven't created yet? On Claude Platform, Enterprise Frontier Safeguards (EFS, a beta feature set up in the Claude Console) offers an organization-wide rule that makes new workspaces use EFS controls. Nothing forces you to define one, since EFS setup treats it as optional. The Console calls it **Policy for new workspaces**.